**My error handler treats every CMEK error from the Claude Messages API as fatal. Should `cmek_key_unreachable` be fatal too?**

No, you can retry that one. On the Messages API, a 503 error with the code `cmek_key_unreachable` means that the request failed because Anthropic couldn't reach your customer-managed encryption key (CMEK). An outage of your key management service (KMS) is one possible cause.

These failures continue until Anthropic can reach the key again, so look at your KMS's health while retrying. Branch on the code to separate this case from a 400 error with `cmek_key_disabled`, which is what the Messages API returns while the key is disabled.